# Decision Guide: Which Layout Does a Plugin Skill Need?

The skill-development skill in Anthropic's plugin-dev toolkit for Claude Code describes three layouts for a skill directory. Each contains `SKILL.md`, the required instruction file, and they differ in which folders accompany it.

**Is the knowledge simple, with no complex resources?** Choose the minimal skill, which is `SKILL.md` alone.

**Does the skill have detailed documentation?** Choose the standard skill, which adds `references/` and `examples/`. This is the recommended layout, suited to most plugin skills.

**Is the domain complex enough to need validation utilities?** Choose the complete skill, which adds `scripts/` as well.

Length is a practical signal for leaving the minimal layout. The content checks call for a focused, lean body in imperative/infinitive form, ideally 1,500-2,000 words and under 5,000 at most, with detail moved to `references/`. The best-practices summary warns separately against more than 3,000 words in `SKILL.md` without `references/`. The stated reason is context: an 8,000-word single file bloats it whenever the skill loads, because all detail comes along every time. The suggested split is a 1,800-word `SKILL.md` with `references/patterns.md` (2,500 words) and `references/advanced.md` (3,700 words), loaded only when needed.

Extra folders carry obligations. Examples must be complete and working, and scripts must be executable and documented.

For templates, the skill points to its siblings in plugin-dev. It recommends hook-development for progressive disclosure (layering detail into separate files) and utilities, agent-development for AI-assisted creation and references, mcp-integration for comprehensive references, plugin-settings for real-world examples, command-development for clear critical concepts, and plugin-structure for good organization.